The role removal test is run after a scope is added to an already configured Keycloak realm for self-hosted Claude Managed Agents grants. First, the administrator assigns the new scope's role to any users that the scope's agents already have. The test follows: each role alone is removed from a test agent's user, and the agent calls a tool that needs it. This assign-and-test step is skipped during the first setup.